To change how the Claude connection behaves, a developer at a meal-kit delivery service has been editing running Kubernetes resources by hand and keeping notes on each tweak in a text file. She would like a defined set of options in place of the notes.

MCP tunnels in Claude Enterprise have one. Configuration covers two areas: proxy settings and chart values. The proxy is the `tunnel-gateway` image in the current release, and chart values are the inputs to the Helm chart. The Helm upgrade commands use `values.yaml` and the name `mcp-tunnel`, so she looks up each tweak in Configuration and keeps her chart values in that file.

The release matters. A `3.0.0-alpha` chart uses different values and image names, so a team on one contacts its Anthropic account team for the steps before creating a token or upgrading.